**Q: We want to try claude-opus-4-7 from a Java service. Which release of Anthropic's SDK added it, and did anything else come along with it?**

The Anthropic Java SDK added claude-opus-4-7 in version 2.26.0, released on 2026-04-16. Two other API additions shipped in that release: token budgets and `user_profiles`. If your build is on 2.25.0 or anything older, it predates all three, and moving to 2.26.0 or later brings them in together. Take care not to confuse this model with claude-opus-4-8, whose support came later, in version 2.35.0 on 2026-05-28.